**Customer-managed encryption keys (CMEK): features that are turned off**

CMEK, short for customer-managed encryption keys, switches off certain features. Anthropic keeps two lists of the affected features: one for Claude Platform and another for Claude Enterprise. If something no longer works once CMEK is set up, look it up in the list for the product you use, since it might be one of the features that CMEK disables.